**Q: I keep seeing `read:org_audit` in Compliance API 403 messages, no matter what I'm trying to read. What is it, and do I need it on top of the other scope?**

You need only one of the listed scopes. `read:org_audit` is a read-only audit scope that covers every Compliance API read endpoint. That is why read endpoints include it in the `Needed one of:` list when they return a 403 for missing scopes:

```text
Missing required scopes. Got: ['read:compliance_user_data'] Needed one of: ['read:compliance_org_data', 'read:org_audit']
```

Here, a key with either `read:compliance_org_data` or `read:org_audit` passes the scope check. Delete endpoints work differently: their message shows `Needed:` followed by the scope that the delete requires.